# Post-incident review: new customers couldn't link after a localhost edit

**Background.** Our app uses Linked billing (Claude Platform OAuth, beta) to bill Claude API requests to customers who link their organizations. It was **Active**. We don't have invoiced billing, under which changes skip domain checks and review.

**What happened.** An engineer changed a `127.0.0.1` redirect URI on the **Settings** tab, expecting no customer impact because the Claude Console doesn't check local URIs for domain proof. That exemption covers only the proof. Changing any redirect URI on a live app, local ones included, sends it to review.

**The domain check.** A homepage or redirect URI edit is the only kind that can prompt for proof, and it makes the Console examine all of the app's domains, edited or untouched. It names any that our organization's proven domains don't cover. Ours were covered. Redirect URIs outside the homepage's domain are also allowed after such an edit, provided that we prove each.

**Impact.** After **Save and send**, **Who can link** reverted to **Test users only**. The old **Test users** list reappeared with its previous members, and we could add or remove people. Linked organizations kept their cap settings, including uncapped ones and those above $50 USD.

**Resolution.** Anthropic approved the change. Any eligible customer could link again, the list was hidden, and the testing cap rules ended.

**Risk we carried.** A rejection would have set the status to **Not approved** with the same restrictions, and the edit would have remained in effect. We couldn't have republished, further edits wouldn't have opened a review, and only Anthropic support could be asked for another.